**Q: Before I add BrightHire to Claude, I'd like to know exactly which tools come with it. How many are there, and what are they called?**

The BrightHire listing in the Claude marketplace names 11 tools:

- `search`
- `get_scheduled_interviews`
- `get_interview_context`
- `get_interview_summary`
- `get_call_ai_notes`
- `get_transcripts`
- `get_candidate_summary`
- `get_scorecards`
- `get_job_description`
- `get_interview_guide`
- `get_coaching_report`

One of the tools is `search`, and the other ten have names that begin with `get_`. BrightHire's stated purpose on that listing is to search, summarize and analyze hiring data, such as interview notes, scorecards, interview guides and job descriptions.